The list of pushable branches, set in `git.allowed_push_refs`, isn't announced to an agent at the start of a self-hosted Claude Managed Agents session. The server names those branches only after it has refused a push. State the target branch in your prompt for this reason. If the settings allow `refs/heads/agent/`, for example, the prompt can say: "Push your changes to the branch `agent/fix-tests`."